Searching repositories, folders and cases, viewing images, creating annotations and reading AI analysis results are the tasks that Claude can carry out once it is connected to Concentriq LS. The Claude marketplace listing for the Concentriq LS plugin, which deals with pathology images, names these tasks in its description: "Connect Claude to Concentriq LS to search repositories, folders, and cases, view images, create annotations, and read AI analysis results."